`/schedule` in Claude Cowork sets a task to run on a schedule. Type it in the prompt, or open Scheduled in the Cowork sidebar. This example builds headline, drivers and outlook slides when a new variance workbook is in the board-prep folder:

```
/schedule Every Monday at 9am, if a new variance workbook is in FY26-Close/Board-prep, build the three exec slides from it and write the .pptx to that folder.
```